When an agent on a Claude 4 model runs with extended thinking during a long session, its thinking blocks can be managed automatically to help keep the conversation manageable. Claude's context editing feature, which offers configurable triggers and retention policies, has a dedicated strategy for these blocks. That strategy requires thinking to be enabled. It is called thinking management, and its identifier is `clear_thinking_20251015`.